**Vaults in Claude Managed Agents**

A vault in Claude Managed Agents is a place to register third-party credentials once and then reference them by `vault_ids` when creating a session. Anthropic handles OAuth refresh. A vault is created with a `display_name` and optional `metadata`, and its ID begins with `vlt_…`. Vaults are workspace-scoped, which means anyone holding a workspace key can reference them; access is revoked by deleting or archiving. All secret values are write-only and are never returned.